**Who decides what runs, and who bears the effect?**

Claude picks the command, and the application's shell carries it out. That division defines the Claude API bash tool: anything Claude asks for in a `tool_use` block is what the application goes on to run, in a session whose files, working directory and environment variables persist. The shell process, the timeout and the safety checks are all the application's responsibility. The security stance that follows has a short name, untrusted input, and it covers every command that arrives through the tool.